**Where the Claude Code `/config` menu saves changes**

The `/config` menu in Claude Code's terminal interface saves each option you change, and the destination file depends on the option:

* Most options go to `~/.claude/settings.json`, the user settings file that applies to you in every project on the machine.
* The output style goes to `.claude/settings.local.json`, the project local file that affects only you in that one project.
* The global config options go to `~/.claude.json`.

A path starting with `~` is in your home directory, while a bare `.claude` folder is the one inside your project.